**My credential helper got called with the subject "null". I'm piping `decode-token` into `jq -r`. Why didn't the wrapper stop?**

With `jq -r`, an absent claim is passed downstream as the literal string `null`. Switch to `jq -re` whenever the claim you extract gates an auth decision, because an absent claim then exits non-zero and your error branch runs.

In a wrapper script for a Claude Code self-hosted environment (public beta on Team and Enterprise plans), the `decode-token` subcommand reads claims from the session JWT, and the check looks like this:

```bash
CREATOR_SUB=$("$CLAUDE_RUNNER_CLAUDE_BIN" self-hosted-runner decode-token \
 | jq -re '.act.sub // "" | select(startswith("user:"))') \
 || { echo "decode-token: verification failed or no human creator" >&2; exit 1; }
```